**I received the reply, so why can't I continue from its ID?**

*Claude's last response stopped at `max_tokens` partway through a tool call. I have its `id` in hand, but continuing the message thread from it gives `thread_not_found`. Surely every response I receive is stored?*

Not every one. With message threads (Claude API beta, header `message-threads-2026-08-12`), the API can serve a turn without storing it, and a response that ends in a tool call cut off by `max_tokens` is one such case. The same 404 code has other causes:

- The thread expired.
- The previous response is still generating.
- A fallback model wrote the previous response under server-side fallback. A thread keeps one model, so that turn isn't stored.

The error response doesn't identify which cause applied. Recover by sending the full conversation, with `system` and `tools`, in a new create request.